**Q: New to the TypeScript Agent SDK. If I switch an MCP server off in one session, is that a one-time thing or does it get remembered?**

For a stdio, SSE, or HTTP server, it gets remembered. When you call `toggleMcpServer()` on the `Query` object for one of those servers, Claude Code also saves your choice for the project, so the toggle reaches beyond the session where you made it.

Within the current session, disabling a server disconnects it and removes its tools. One version condition applies to these server types: if you added the stdio, SSE, or HTTP server mid-session with `setMcpServers()`, removing its tools requires Claude Code v2.1.285 or later.